**How do I fix "Google Cloud credentials expired or invalid" in Claude Code? One machine uses my own sign-in and another uses a service account key.**

Each needs a different fix for this 401 from Google Cloud's Agent Platform. On the machine with application default credentials, run the command named in the message if `gcpAuthRefresh`, the setting for a refresh command, supplies one, or run the following, then complete the sign-in and retry:

```bash
gcloud auth application-default login
```

On the service account machine, confirm that `GOOGLE_APPLICATION_CREDENTIALS` points at a valid key file.

Two exceptions apply. When the hint says credentials are managed by this environment, retry or contact your administrator. With `CLAUDE_CODE_USE_ANTHROPIC_GOOGLE_CLOUD` set, follow the steps for Claude Models on Google Cloud (Anthropic managed).